**Q: I'm new to this. Is posting in a channel the only way to reach Claude in Slack? Sometimes I just want to ask something quietly.**

Claude Tag, the Slack integration in beta on Team and Enterprise plans, gives you three ways in:

- **Channel tagging.** Tag @Claude in a channel to hand over a task, then follow its progress in the thread.
- **Direct message.** Start a private conversation with @Claude. This suits your quiet questions.
- **AI assistant panel.** Click the Claude icon in Slack's AI assistant header, and a panel opens on the right side of the Slack window. You can reach Claude this way from anywhere in the Slack app.

Direct messages and the panel use the capabilities enabled in your own Claude account, whereas channel tagging uses what an admin set up for that channel.